# How to Upload a PDF and Ask Claude About It in TypeScript

These steps use the Claude Files API, which stores a file so that Messages API requests can reference it by ID. The Files API is out of beta. Call it through `client.files` with no beta header, using version 0.119.0 or later of `@anthropic-ai/sdk`.

**Step 1: upload the file.** Import the `toFile` helper along with the client, wrap a read stream with it, and state the file's type.

```typescript
import Anthropic, { toFile } from "@anthropic-ai/sdk";
import fs from "fs";

const client = new Anthropic();

const uploaded = await client.files.upload({
  file: await toFile(fs.createReadStream("report.pdf"), undefined, {
    type: "application/pdf",
  }),
});

console.log(`File ID: ${uploaded.id}`);
console.log(`Size: ${uploaded.size_bytes} bytes`);
```

The returned object gives the file ID in `id` and the size in bytes in `size_bytes`.

**Step 2: reference the file in a message.** Put a `document` block beside the text block that holds the question. The same block form serves PDFs and text documents.

```typescript
const response = await client.messages.create({
  model: "claude-opus-5-6",
  max_tokens: 16000,
  messages: [
    {
      role: "user",
      content: [
        { type: "text", text: "Summarize the key findings in this report." },
        {
          type: "document",
          source: { type: "file", file_id: uploaded.id },
          title: "Q4 Report",
          citations: { enabled: true },
        },
      ],
    },
  ],
});
```

Here `source` points at the uploaded file, `title` names the document, and `citations: { enabled: true }` turns citations on.

**Step 3: read the answer.** The response content is a list of blocks, so check each block's type before reading its text.

```typescript
for (const block of response.content) {
  if (block.type === "text") console.log(block.text);
}
```

To ask a second question about the same report, repeat step 2 with the same `uploaded.id` and skip the upload.